`n_top_genes` and `batch_size` are the two parameters that the veloVI troubleshooting table recommends lowering, in the scvi-tools skill of Anthropic's bio-research plugin. Noisy RNA velocity streamlines are attributed to too many genes, so `n_top_genes` should be reduced. A memory error is attributed to a large dataset, so `batch_size` should be reduced. The reference's examples set them here, where `vae` is the veloVI model:

```python
scv.pp.filter_and_normalize(adata, min_shared_counts=20, n_top_genes=2000)
vae.train(max_epochs=500, early_stopping=True, batch_size=256)
```